Passing validation does not by itself mean that a region applies a customer-managed encryption key for Claude on Google Cloud's Agent Platform. In the Claude API's beta Google-managed data controls, a key that has passed but is not yet applied still shows `pending`, the same value used during validation. Only a validated key that the region applies shows `active`. A region without any key shows `not_configured`, and `failed` and `suspended` complete the set. These five values are the `type` of each entry in the `cmek` control's `status` map.